**Lab exercise: observe one Claude request three ways**

You need Node.js 20 LTS or later, or Bun 1.0 or later, plus the Anthropic TypeScript SDK (`@anthropic-ai/sdk`) and a script that calls `client.messages.create()`. Debug logs can show sensitive data from request and response bodies, even though the SDK redacts some authentication headers, so use a throwaway prompt.

**Part 1: the console.** Create the client with `new Anthropic({ logLevel: "debug" })` and run the script. With no `logger` option, output goes to `globalThis.console`. Expect headers and bodies, with nested values shortened by Node.js and Bun. Find the `messages` field, which appears as `[Array]`.

**Part 2: a logging library.** Switch to pino:

```typescript
import pino from "pino";

const logger = pino({ level: "debug" });

const client = new Anthropic({
  logger: logger.child({ name: "Anthropic" }),
  logLevel: "debug"
});
```

The debug messages arrive, but headers and bodies are gone, because pino prints only the text of each message. Now make two changes, one at a time:

1. Remove pino's `level`. Its default, `"info"`, hides the debug messages that the SDK sends.
2. Restore it and remove `logLevel`. The SDK falls back to `'warn'` and no longer passes debug messages to the logger.

Both filters have to allow a message before you see it. To repeat this part with another library, try winston, bunyan, consola, signale or @std/log, which are also supported.

**Part 3: a trace.** OpenTelemetry tracing records operations as spans. If your application registers an OpenTelemetry tracer provider, the SDK emits a span for each request that it sends. With a provider registered, run the script again and look for the request's span.